Thinking on Claude Platform has the zero data retention (ZDR) status Eligible. The status comes with a condition: restrictions apply to Covered Models. It concerns one endpoint, `/v1/messages` with `thinking`, which is the Messages API request in which Claude reasons through a problem before giving its answer. The feature is available on every Claude model, so the Covered Models restriction is the point to check for the model in use.